Lucía manages the product for a sales-coaching service with many customers. She asks her team whether one shared Zoom credential can serve everyone, or whether each customer has to grant access personally. For a SaaS app built for other Zoom users, the Zoom plugin's OAuth guide points to User Authorization OAuth, and it describes that flow as user-controlled: people authorize access to their own account.

The tokens are per user as well. Every person who authorizes the app gets an individual access token, which is sent with API requests, and an individual refresh token. The guide says tokens can be refreshed while the refresh token remains valid. That lifetime varies, and about 90 days is common, so Lucía's team should not plan around 90 days as a fixed number. In practice the service keeps a separate token pair for each customer.